Oskar wants an agent to read property listings from MongoDB Atlas. His first idea is to hand the agent the connection string and let it run queries itself, but he would rather keep that credential on his own server.

Custom tools in Claude Managed Agents fit this. The agent loop and sandbox run on Anthropic's side, while the application owns the data path. In the Claude Cookbook's MongoDB Atlas fraud-review agent, each data-tool call is serviced by a host-side handler that runs `pymongo` in the application's own Python process, so the MongoDB credential never leaves that process. Oskar maps tool names to functions, where `coll` is his `pymongo` collection:

```python
HANDLERS = {
    "get_listing": lambda inp: coll.find_one(
        {"listing_id": inp["listing_id"]}, {"_id": 0}
    ),
}
```

His loop runs the matching handler for each `agent.custom_tool_use` event and returns the output as a `user.custom_tool_result` event.